The `@` character works as a status check for named background subagents in Claude Code. A subagent is a delegated worker inside one session that does a side task in its own context and returns a summary. Type `@` followed by the first letter of the subagent's name, and its status appears. The check applies to named subagents running in the background of the current session.